To run a TypeScript Agent SDK session at `xhigh` effort with ultracode on, send `{ ultracode: true, effortLevel: "xhigh" }`. To enable ultracode and leave effort where it is, send only `ultracode`; versions before Claude Code v2.1.284 raised the level to `xhigh` in that case as well. A shorthand, the effort value `"ultracode"`, exists from v2.1.203, but it is missing from the TypeScript type and settings files don't take it. Only `applyFlagSettings()`, in streaming input mode, accepts that shorthand.

```typescript
// q is the Query object returned by query()
await q.applyFlagSettings({ ultracode: true });
```